The night before launch, the owner of a ski-rental sizing chatbot wants evidence that the Microsoft Entra tokens from her Azure Kubernetes Service (AKS) pods will be accepted by the Claude API. Her federation issuer, the Anthropic record that trusts her Entra tenant under Workload Identity Federation, came from the Claude Console's **Microsoft Entra** tile, which sets `max_jwt_lifetime_seconds` to `7500`.

The test is one subtraction. She decodes an Entra-issued token and computes `exp` minus `iat`. Suppose `exp` is 1775527120 and `iat` is 1775518120: the difference is 9,000 seconds, above 7,500. She must edit the issuer on the **Issuers** tab of the Workload identity page and raise `max_jwt_lifetime_seconds` to match. Until then, exchanges fail with an opaque `401` `authentication_error` whose message is `Authentication failed`. Raising the limit has a cost, because a leaked Entra token stays exchangeable for longer.